A developer who has inherited a back-office assistant wants to find where its model is chosen, how many tools it has, and where its instructions come from. For the Managed Agents merchant agent in the anthropics/commerce-agents repository, two files under `merchant-agent/managed-agents` answer this.

The manifest, `merchant-agent/agent.yaml`, describes the hosted agent. It sets the model and the effort, and it declares 5 skills, 18 merchant tools and 4 presentation tools.

The system prompt, `merchant-agent/system.md`, is not written independently. It is derived from `merchant_agent.prompt.build_static_system`, and the header of the file lists what differs from that function's prompt. Reading the header first tells the developer how the hosted agent's instructions depart from the shared prompt, and `scripts/check.py` compares the derived file with its origin.